**Q: If I already give the Claude Agent SDK a JSON Schema, does the prompt wording still matter? The schema spells out what I want, so I've been writing vague one-liners.**

The wording still matters. A schema passed through `outputFormat` (TypeScript) or `output_format` (Python) defines the shape of the data, but an ambiguous prompt makes it harder for the agent to know what output to produce. An ambiguous task is one of the typical reasons structured output generation fails in the Claude Agent SDK, along with an overly complex schema and reaching the retry limit on validation errors. Write a clear prompt that states the job. For a schema that collects TODO comments and their authors, a prompt such as "Find all TODO comments in this codebase and identify who added them" names what to gather.